A records clerk is clearing out old conversations on a slow afternoon. One of them is where she made the onboarding presentation that her team still uses, and she hesitates before removing it.

In Claude Desktop for Claude for Government, deleting a conversation can also remove the work made in it with Design and Slides, the beta feature for designs and slide decks. The confirmation tells her which case applies, so she should read it first:

- If it mentions artifacts or is titled **Delete chat**, the designs and decks made in that conversation are deleted too. In Claude Desktop 20.3155.0 or later there is one exception: those she also changed in another conversation are not deleted.
- Otherwise, the designs and decks stay on the **Artifacts** page.

If the confirmation matches the first case, she can open the deck and export it before deleting the conversation.